The one-sentence parallel tool use prompt for Claude 4 and later models is added to the system prompt of a Claude API request. It asks Claude to call the tools for independent operations at once instead of one after another:

```text
For maximum efficiency, whenever you need to perform multiple independent operations, invoke all relevant tools simultaneously rather than sequentially.
```

Where the default isn't sufficient, the recommended option is a stronger version enclosed in `<use_parallel_tool_calls>` tags.